**I thought `handleItem` only worked from environment variables. I'm looping over the poller myself and already have the `work` object. Can I pass it in?**

You can. In the Anthropic TypeScript SDK, the self-hosted worker's `handleItem` reads environment variables when called with no arguments, and it also accepts explicit values taken from a claimed work item of a managed-agents session:

```ts
await client.beta.environments.work.worker({ workdir: '/workspace', tools }).handleItem({
  workId: work.id,
  environmentId: work.environment_id,
  sessionId: work.data.id,
  environmentKey: process.env.ANTHROPIC_ENVIRONMENT_KEY!,
  workSecret: work.secret ?? undefined,
});
```

When `work` comes from your own loop over `client.beta.environments.work.poller(...)`, iterate the poller with `autoStop: false`. The poller normally stops each item when your loop body returns, and `handleItem` stops the item itself.